At the end of a shift, a permit technician wants to leave the Claude for Government web portal properly rather than just closing the tab. At the bottom of every page in the Account portal, where users view their own details, the footer shows her email address and a **Sign out** button. Selecting it ends the session she is currently using. The next morning she may or may not be asked for her credentials: that depends on her agency's single sign-on setup. If she also wants to end a session in another browser or Claude application, the **Sessions** tab of the same portal lets her sign it out remotely.